The optional Excel formatting checklist in the comps-analysis skill (market-researcher plugin, anthropics/financial-services) describes how a comparable company spreadsheet should be laid out. It asks that no borders be applied, that column widths be uniform, and that row heights be consistent, typically 20-25pt for data rows. All metrics are to be center-aligned. Numbers should show proper decimal precision and thousands separators. Because the checklist is optional, these items can be adapted to what the user prefers.